Measuring the token cost of a prompt that lets Claude call functions works the same way as for a plain request. Take an application that sends a `get_weather` tool definition together with a weather question to the Claude API. The response it gets back states how many input tokens and how many output tokens the request involved. Those two counts are found in the reported `usage` metrics, which tool use responses include just as other Claude API responses do.